**Upgrading Ruby code that uses `display_title` or `latest_version`**

Ruby code that passes `display_title` when it creates a Skill with `client.beta.skills.create`, or that reads `display_title` or `latest_version` from the result, targets the beta shapes that preceded 2026-08-27. On that date, release 1.67.0 of Anthropic's Ruby SDK renamed both fields on the beta Skill object. The create keyword and its matching attribute became `display_name`, while the other attribute of `BetaSkill` became `latest_version_id`.

```ruby
# Before 1.67.0    -> Since 1.67.0
# display_title    -> display_name       (attribute and create keyword)
# latest_version   -> latest_version_id
```